**Q: We're adding three new tools to our hosted MCP server next sprint. I assume that means cutting a new version of our Claude plugin so users get them?**

No new plugin release is needed. A Claude plugin's MCP connector points at your remote MCP server, and tools you add to that server later reach every plugin that references it. Once your three tools are live on the server, they become available through your existing plugin. The same holds if several Claude plugins reference that one remote server: each of them gets the added tools without being republished.